Orphaned advisor blocks are `server_tool_use` and `advisor_tool_result` blocks left in a conversation's history after the advisor tool (beta) has been dropped from the `tools` array. The advisor tool lets a Claude executor model consult a higher-intelligence advisor model. Anthropic's May 13, 2026 computer use guide gives three reasons a developer might drop it: hitting a conversation-wide cap, changing config, or switching models. The Claude API then returns a 400 on the next request, because the tool those blocks reference is no longer declared.